# Change request: create the `org:admin` federation rule

**Summary.** Let the GitHub Actions workflow in `my-org/my-repo` manage our Workload Identity Federation (WIF) configuration on Claude Platform through the Admin API.

**Why this is a manual change.** The rule that gives a workload `oauth_scope: org:admin` must be made by a person in the Claude Console. A pipeline cannot grant itself this access. The step happens once for this organization, after which the workflow can manage federation issuers and all workspace-scoped federation rules by API.

**Procedure.**

1. Open the Workload identity page at `platform.claude.com/keys/workload-identity`.
2. Select **Connect workload** and define one rule for the workflow.
3. Under **Advanced rule options**, set the OAuth scope to `org:admin`.
4. Let the wizard create a service account with the Admin organization role, or pick an existing admin service account when asked. The target's `organization_role` must be `admin`.
5. Set `subject_prefix` to the protected branch: `repo:my-org/my-repo:ref:refs/heads/main`.

**Impact.** Tokens minted through this rule reach the whole organization. The WIF endpoints ignore workspace binding, so binding the rule to a workspace does not narrow what those endpoints allow. Only admin-role users and service accounts can hold the scope.

**Rejected alternative.** The value `repo:my-org/my-repo:*` was proposed for convenience. A `subject_prefix` is compared exactly unless it ends in `*`, and this wildcard would also admit `pull_request` runs, including those triggered from forks. Anyone able to open a pull request against the repository could then mint an `org:admin` token. The rule therefore names one exact workload identity.